**Decision guide: does a company belong on the lead-finder list?**

The lead-finder skill in Anthropic's Small Business plugin scores prospects on fit (40%, the match to the customer profile from `icp_method.md`), signal (40%, evidence of current activity) and reachability (20%, access to the decision-maker), each rated 0 to 10. These questions, drawn from its scoring guide, decide whether a company is listed.

**How well does it match the profile?** At a fit of 0–2, leave it out. At 3–4 it is adjacent and worth including only when signal is strong. A 5–6 is plausible but missing something that matters, a 7–8 meets the core criteria while being off on one secondary dimension, and a 9–10 matches every criterion.

**Does it match a counter-pattern?** Some profiles contain one, such as "under 10 employees churns". A company that matches it can rate no higher than 4 on fit, whatever else is in its favor.

**Is the signal weak or missing?** Neither case rules a company out by itself. Finding nothing rates 2, which the guide labels "Not disqualifying, just cold". A recent website or brand refresh rates 5, because the company is investing but the evidence of need is weak. Seasonal timing in line with its buying cycle rates 6, as the moment is right even without a specific trigger.

**Does it score at least 4?** Anything below 4 is dropped entirely, even if the list then falls short of a target count. Weak rows make the ranking meaningless, and the guide says the ranking is the product. As an illustration, with reachability at 3 and no signal found, a fit of 9 totals 5.0 and stays, while a fit of 4 totals 3.0 and goes.